**One project, two paying departments**

Sales and support share a Claude project, and their finance partner wants the cost divided 60/40, a cap on each department's code, and a misspelled code corrected.

Project tags on Claude Enterprise do none of these. Splitting spend across tags, renaming tags or values, and spend limits by tag aren't included.

What a project can carry is up to 16 separate tags, each a different category, such as `cost_center` and `client_matter`. Each tag holds one value per project, so the project's spend can't be divided between two values of `cost_center`. Since work in a project uses that project's tags, separate projects with their own `cost_center` values would report the two departments apart. For the misspelling, an Owner can add the correct value to the tag's list.